**Q: New admin here! Can I list usage for just the skills that are shared with our whole organization?**

You can filter on share status. The Claude API's Get Skill Usage endpoint, available on a Claude Enterprise plan with an API key that has the `read:analytics` scope, returns a `share_status` field with the value `private`, `organization` or `public`. Filter it with `filter[]=share_status:{value}`:

```
GET /v1/organizations/analytics/skills?date=2026-07-01&filter[]=share_status:organization
```

Share status applies to claude.ai only. The field is null for skills used only in Claude Code or Office, which have no per-skill share-status concept. It is also null when share-status reporting is not yet available for your organization.